Amara's terminal tool explains failing database migrations. She turned streaming on, but her code appends each fragment to a string and prints it once at the end, so users still stare at an idle cursor until the whole explanation lands.

Streamed output from the Claude API should always be flushed for immediate display, and in TypeScript the recommended call for that is `process.stdout.write()`. Writing each fragment the moment it arrives makes the explanation grow on screen:

```typescript
const stream = client.messages.stream({
  model: "claude-opus-5-6",
  max_tokens: 64000,
  messages: [{ role: "user", content: "Explain why this migration failed: ..." }],
});

stream.on("text", (delta) => process.stdout.write(delta));
await stream.finalMessage();
```

The SDK's `text` event passes only the delta string, so it goes straight to standard output. This advice fits a terminal; for a web UI, buffering a few tokens before rendering is worth considering instead.